`usageTags` is a beta setting for third-party (3P) deployments of Claude Desktop, and v19.28495.1 (2026-12-15) changed it in three ways. With `chatsAndSessions`, people could tag chats and Code sessions that sit outside projects. With `header`, a tag was also sent to the organization's model provider as a request header. Tags began working in SSH and WSL sessions as well.